**Which Claude Code version checks Haiku 4.5 and Opus 4.5 subagents?**

A team that runs subagents on Haiku 4.5 or Opus 4.5 in Claude Code's auto mode, with Amazon Bedrock as the provider, may want Bedrock to check those subagents' actions before they are carried out. For these two models, choosing the model isn't sufficient, since the installed Claude Code release also matters. The checks need v2.1.341 or a later version.